Breaking a big assignment into study sessions and placing them around classes, work shifts, the gym and plans with friends is part of what one Claude marketplace plugin says it does. The input is informal: a user describes the week to Claude in the same manner as texting a friend. From that description the plugin adds tasks and fixed events and assembles the plan. These claims come from the marketplace listing for Goony, a weekly planner.